**Q: Am I right that Content Studio's blog skill produces longer pieces than its LinkedIn one, somewhere around a thousand words?**

Yes. In TechWolf's Content Studio plugin, the `write-blog-post` skill is described as "Longer-form than LinkedIn (800-1200 words) with section structure." A post of about a thousand words sits in the middle of that range, and it is organized into sections.

The skill writes or develops a blog post, and the Claude marketplace listing names four kinds of blog work for it: writing, drafting, developing ideas into drafts, and editing. It applies whether you start from an idea or from an existing draft that needs revision. LinkedIn content goes to a separate skill, `write-linkedin-post`.